A finance director at a mid-sized manufacturer spends much of each quarter on budgets and forecasts. Her team has started working in Claude, and she wants to know whether Claude can be linked to planning software built for finance departments.

The Claude marketplace has a plugin listing for Jedox at https://claude.com/marketplace/plugins/jedox. The plugin connects Claude to Jedox, which is AI-driven FP&A and performance management software. FP&A stands for financial planning and analysis. The listing describes Jedox as "the most adaptable AI-driven FP&A and performance management software." That superlative is the listing's own wording, so she should read it as the listing's claim about the product.

To set up the connection, she opens the Jedox listing and selects "Add to Claude", a link that opens in a new tab.